**The CMEK key policy has an `<ORGANIZATION_UUID>` placeholder. I was going to paste our ID with the `org_` at the front. Correct?**

Leave the prefix off. The AWS KMS key policy for customer-managed encryption keys (CMEK) in Claude takes your Anthropic organization ID as the bare UUID, without `org_`.

You can copy the ID from either of two places. In the Claude Console, open the Organization settings page at platform.claude.com/settings/organization. In claude.ai, go to **Organization settings** and open the **Organization and access** page.

The value replaces the placeholder in this condition:

```json
"kms:EncryptionContext:anthropic:org_uuid": ["<ORGANIZATION_UUID>"]
```

If a colleague creates the key in AWS, send them the ID, since whoever creates the key needs it.